**Q: I'm a grad student pointing Claude Fable 5.2 at an unsolved combinatorics question. I don't care if each answer takes ages. Which setting should I reach for?**

Your case fits `max` effort. The effort level governs how much the model thinks and how much time and how many tokens a turn consumes. For Claude Fable 5.2, open-ended problems such as mathematics and scientific discovery are the most reasonable use of `max`. More broadly, the level exists for measuring the model's ceiling and for the rare task where time and tokens don't matter.

Make sure tokens are as unconstrained as your patience, because turns at `max` are slow and use many more tokens than `xhigh`. Gains above `high` are also uneven and task-dependent, so compare results across levels.